**The `tools` list of `tool_runner` (Anthropic Python SDK)**

The `tools` list passed to `client.beta.messages.tool_runner`, the beta tool runner of the Anthropic Python SDK, holds the functions that Claude can call during the loop. The runner dispatches each tool call by name. To add a second tool, decorate another function with `@beta_tool` and put it in the list. In this example, `second_tool` is a placeholder for your own function and `zoom` is the Claude Cookbook's image zoom tool.

```python
@beta_tool
def second_tool(image_index: int = 0) -> list:
    """Describe what this tool does."""
    ...

runner = client.beta.messages.tool_runner(
    model=model,
    max_tokens=8192,
    tools=[zoom, second_tool],
    messages=messages,
    max_iterations=20,
)
```